One header value cannot be skipped when archiving a tunnel certificate in the Claude API: `mcp-tunnels-2026-06-22`, passed in `anthropic-beta`, which holds an array of beta names. The research-preview Tunnels API demands that value. Two further headers are optional strings, namely `anthropic-version` and `anthropic-workspace-id`. Together these three are the Anthropic headers accepted by Archive Tunnel Certificate, `POST /v1/tunnels/{tunnel_id}/certificates/{certificate_id}/archive`.